Devon writes and records folk songs, and a producer friend keeps telling him to try AI on everything first and then drop whatever feels wrong. Devon finds that order backwards, but he has no better method to offer.

The Claude Academy course "AI Fluency for Creative Work" takes the opposite order as its central stance. A learner begins with no AI use. From there, the learner applies the analytical tools that the course introduces and lets that analysis determine whether to opt in to AI and how. For Devon, this means that his songwriting starts out AI-free, and nothing has to be removed later because it crept in untested. If he ends up using AI in his practice, he does so because he examined the question and chose it.